A developer who has deleted sessions or environments with Anthropic's TypeScript SDK may look for the same call on agents and not find it. Beta sessions and beta environments offer deleting as well as archiving, but for agents only archiving is listed. That operation posts to /v1/agents/{agent_id}/archive, hands back a `BetaManagedAgentsAgent`, and is named `client.beta.agents.archive`.

```ts
client.beta.sessions.delete(sessionID, { ...params })
client.beta.environments.delete(environmentID, { ...params })
// Agents: archive is listed, delete is not
client.beta.agents.archive(agentID, { ...params })
```